**Letting an agent trigger your test suite from Go**

A code-review bot needs its agent to be able to request a test run, with the bot's own Go code executing the tests and the result going back to the agent. A session already exists, and the developer wants the setup call.

The session tool runner in the Go SDK for Claude Managed Agents (beta) runs allowed custom tool calls and sends their results. It is created on the session's events service:

```go
runner := client.Beta.Sessions.Events.NewToolRunner(runCtx, session.ID, anthropic.SessionToolRunnerOptions{
    Tools: []anthropic.BetaTool{runTests},
})
defer runner.Close()
```

`NewToolRunner` takes three arguments: a context, the session ID and the options. `runCtx` is a cancellable context shared with the bot's own event loop. `runTests` is an `anthropic.BetaTool` built with `toolrunner.NewBetaToolFromJSONSchema`. The deferred `runner.Close()` closes the runner when the function exits, and iterating `runner.All()` drives it.